Before letting his team install anything new, the operations lead at a small IT services firm wanted a plain inventory. One of his engineers had asked to add the Griffin31 plugin to Claude, and his question was simple: what does it actually contain, and what does it talk to?

The plugin's marketplace listing answers both under "What's included." There are three parts. The first is a connector named Griffin31, and the address it connects to is `api.griffin31.ai`. The other two are skills. One is called `get-started`, which opens the Griffin31 account when an engineer greets Griffin or begins work on a tenant. The other is called `remediate`, which fixes Griffin31 recommendations in the customer's Microsoft admin portals, one approved change at a time. So his inventory for the Griffin31 plugin came to one connector, pointed at `api.griffin31.ai`, and two skills.